# Members, groups and roles in Claude Enterprise

Claude Enterprise controls access with role-based access control (RBAC), which has three parts. *Members* are the people in the organization. *Groups* are named sets of members. *Roles* are sets of permissions attached to a group.

Groups exist because of scale. An organization may have anywhere from hundreds to tens of thousands of members, and configuring them one by one doesn't work at that size. A group lets an administrator configure capabilities for many members in one step. Claude reads groups automatically from the organization's identity provider (IdP) through the SCIM sync. An organization that doesn't sync creates its groups by hand in Organization settings.

Because access is set by role, the way to learn what a member can do is to review the roles on that member's groups. A change to a role reaches every member of the group at once.

Roles come in three kinds:

- **Admin roles** (Primary Owner, Owner, Admin) determine who can change settings.
- **The user role** (User) covers what members can do in Claude: capabilities, model access, and which tools Claude may use on their behalf.
- **Custom roles** are permission sets that the organization defines when the built-in roles don't fit. A custom role can carry admin permissions or user permissions.

One group structure serves every surface, meaning every Claude product such as Cowork or Claude Code, that the organization's contract covers. There is no separate structure per surface. The role attached to a group applies across all of them, so what it grants in one product doesn't have to be rebuilt for the next.